When planning throughput for long-context work on the Claude API, a developer looks at the standard account rate limits, because those govern requests at every context length. A short prompt and a prompt that uses the 1M token context window fall under the same limits. This dates from March 13, 2026, when the dedicated 1M rate limits were dropped for all models that support that window.